**CVP restricted model: lead time on cloud providers**

The Cyber Verification Program (CVP) gives approved organizations access to a restricted Claude model, and on cloud providers that access follows approval by about five business days. A committed contract adds two more items to the process: a form and a private offer in the cloud marketplace. Admins moving from Claude Enterprise to Claude Desktop on a cloud provider should build this lead time into their schedule.